A developer of a crop-planning advisor never changed the storage setting of the Claude Platform workspace. A teammate now asks whether the vendor keeps anything from those conversations, and the developer guesses that it doesn't, since the data is encrypted.

The guess is wrong for this workspace. It is on the default "Anthropic managed" option, which uses Anthropic-managed storage, and there Anthropic stores encrypted copies of the workspace's prompts and responses. For that reason the workspace isn't on Enterprise Frontier Safeguards (EFS).

EFS is the beta Zero Data Retention offering for eligible organizations that use Claude's most capable models, and under it Anthropic retains no prompts or responses. It requires a bucket in the organization's own cloud account. That bucket receives Sealed Safety Data: prompts, responses, and model reasoning encrypted in Anthropic's format.